"One model per conversation" is the rule for model selection on Claude Platform. The application picks a Claude model when the conversation opens and keeps it until the conversation ends. The rule does not force a whole product onto a single model: different kinds of traffic can run on different models. A support product could, for example, serve short lookup chats with one model and long troubleshooting sessions with another, provided that each chat or session stays on the model it started with.